# How to List Wallets for a TRES Finance Rollup Rule

A rollup rule in TRES Finance consolidates repetitive sub-transactions into one entry per interval. It is keyed on four dimensions: internalAccount (the wallet), asset key, platform and balanceFactor (the direction). Filters on fees, methodIds, subtxType, amount bounds or counterparties are optional and narrow the rule further. These steps show how the `tres-rollup-rules` skill inventories wallets, the first of those dimensions.

**1. Have the connector in place.** The skill ships in the official TRES Finance plugin for Claude Code, which handles blockchain accounting workflows, ledger management and transaction analysis. The TRES Finance MCP connector is a requirement of the skill.

**2. Use the connector's tools.** Every GraphQL operation goes through the `execute` tool. When unsure about a query, check it with `validate_query` first.

**3. Run the wallet query.**

```graphql
query Wallets { internalAccount { totalCount results { id name identifier parentPlatform platforms balancesCount status } } }
```

**4. Collect each `id`.** The wallet's `id` is an integer, and it is the value that a rule takes as `internalAccountId`.

**5. Read the platform fields correctly.** A wallet exposes `platforms`, which is a list, and `parentPlatform`, which is a string. Although platform is one of a rule's dimensions, wallets have no singular `platform` field to request.

**6. Keep input names in camelCase.** All variable keys and nested input fields must be written like `internalAccountId` and `balanceFactor`. The skill rules out snake_case for them entirely.